"It's one paragraph about time off. Why would it need a review?" asks the operations director of a logistics firm, who wants the edit published this week. The handbook-updates skill in Anthropic's employment-legal plugin (from the anthropics/claude-for-legal repository) was written on the premise that handbook changes have ripple effects, and its own example is this very case. In its words: "Change the PTO policy and you've affected the final pay calculation, the leave policy cross-reference, and three state supplements." PTO is paid time off, and a state supplement modifies a handbook policy for one state. The skill's stated purpose is to find those ripples before they become inconsistencies. It does so by searching the handbook for references to the changed policy and checking each state supplement against the new language.